The branded healthcare consult scenario in the Zoom plugin's Android Meeting SDK skill includes an enforcement requirement alongside its guidance on UI. It tells the app to "Enforce strict permission and foreground-service handling." The Zoom plugin is a partner-built plugin for Claude published in the anthropics/knowledge-work-plugins GitHub repository, and this scenario is the second of its three high-level Android scenarios.